Eight meeting states get their own log line in the C++ meeting listener that the partner-built Zoom plugin, in Anthropic's knowledge-work-plugins repository, offers for Windows Meeting SDK apps: idle, connecting, waiting for the host, in the meeting, disconnecting, reconnecting, failed and ended. Their constants are `MEETING_STATUS_IDLE`, `MEETING_STATUS_CONNECTING`, `MEETING_STATUS_WAITINGFORHOST`, `MEETING_STATUS_INMEETING`, `MEETING_STATUS_DISCONNECTING`, `MEETING_STATUS_RECONNECTING`, `MEETING_STATUS_FAILED` and `MEETING_STATUS_ENDED`. Unlisted values print as UNKNOWN. The switch belongs to `MeetingServiceEventListener::onMeetingStatusChanged`, and one of its cases is:

```cpp
    case MEETING_STATUS_WAITINGFORHOST:
        std::cout << "Meeting status: WAITING FOR HOST" << std::endl;
        break;
```